**`lapsed` but `status` still says `completed`**

*Confused: the attestation ended, yet the activity shows `status: completed`. Is it still valid?*

No, it has ended. On a `lapsed` activity of type `org_security_control_attestation_updated` in the Compliance API's Activity Feed, `status` is the value that ended, not a value still in force. It can be `completed`, `accepted_risk`, or `control_failed`, and it equals `previous_status`.

Three limits apply to `lapsed`:

- The activity can come later than the change that caused it.
- An attestation of a manual control never gets one.
- Not every change that could end an attestation gets one.

Silence from the feed is therefore no proof that a Security posture attestation still stands.